The Claude API's Add Workspace To Service Account endpoint can be called with curl as shown here, adding a service account to a workspace as admin:

```bash
curl https://api.anthropic.com/v1/organizations/service_accounts/$SERVICE_ACCOUNT_ID/workspaces \
    -H 'Content-Type: application/json' \
    -H 'anthropic-version: 2026-10-21' \
    -H "Authorization: Bearer $ANTHROPIC_API_KEY" \
    -d '{
          "workspace_id": "workspace_id",
          "workspace_role": "workspace_admin"
        }'
```

Despite the variable name `ANTHROPIC_API_KEY`, the bearer value has to be an OAuth access token with the `org:admin` scope. An Admin API key is not accepted.